Detecting a declined response in the Python Agent SDK (`claude-agent-sdk`) can't rely on `terminal_reason`, which may say `"completed"` or `"api_error"` for such a run, nor on `subtype`, which usually says `"success"`. The value that identifies it is `"refusal"` in `data["stop_reason"]` of the `ResultError`, the exception raised since version 0.2.140 when a run ends with an error result message.

```python
def handle(e: ResultError) -> None:
    if e.data.get("stop_reason") == "refusal":
        print("Response was declined")
    elif e.terminal_reason == "api_error":
        print("API error")
```